**Q: I switch between Claude and another AI assistant during the week, and I keep losing track of my to-dos. Someone mentioned Taskaid. What is it?**

Taskaid, listed in the Claude marketplace, is a personal workspace for task management and day planning. The workspace is shared by every assistant you connect to it, so your tasks and plans are not confined to the conversation where they first came up. Work that you start in one chat, or in a different assistant, carries on where it left off. The listing describes Taskaid as a workspace "between you and your agents, so work continues across conversations and assistants." For your setup, both Claude and the other assistant need to be connected to Taskaid in order to share it.